Drafting the on-call handbook for a product-search team, an engineer reaches the new indexing agent, whose commands will execute on the team's own servers. She needs to list what her colleagues now own.

That setup is a self-hosted sandbox in Claude Managed Agents (beta), where a program called a worker executes tool calls on your machines. Her list has these entries:

- The worker hosts, their hardening, and their network limits
- The environment key that the worker authenticates with
- The sandbox lifecycle
- Mounting files and GitHub repositories

Network reach follows the team's own network policy, not rules set on an Anthropic-run environment. One entry changes by platform: on Claude Platform on AWS and Claude Models on Google Cloud (Anthropic managed), the worker uses the platform's credentials instead of an environment key. In a cloud environment, by contrast, the team would operate nothing.